**What fixes the Plugins API problems caused by an unavailable key?**

*Hi all. Our customer-managed encryption key was unavailable, and the Plugins API in our Claude Enterprise org got messy: null names, failed uploads, a delete that wouldn't go through. Do these each need a separate fix?*

They share one fix, which is restoring the key. Once it is available again, all of these effects clear:

- `display_name`, `description`, `manifest_version`, `release_notes`, and `components` stop coming back as `null` because of the outage.
- Archive downloads, creates, version creates, and served-version changes stop returning `400` with `cmek_key_disabled` or `cmek_key_network_blocked`.
- Deletes of library marketplace plugins are no longer blocked by the key.

The plugin whose delete returned `400 cmek_key_disabled` was not deleted, so send that request again.